**From a plain description to a complete form**

Describing the information to be gathered is enough to get a full form in Claude. After the form is generated, any adjustments are made by continuing the conversation in natural language. This describe-then-refine workflow is how the Jotform connector for Claude works, according to its Claude marketplace listing: the user states what to collect, and Jotform produces the form for the user to refine.